**Briefing for supervising professors: what the `status` skill sends you and what it leaves to you**

Students in a law school clinic that runs the legal-clinic plugin (from Anthropic's anthropics/claude-for-legal repository) can draft a report for you with `/legal-clinic:status internal`. The skill assumes that you know the law and want to see where the case stands and what the student needs from you.

An internal report has five parts. It states the procedural posture, meaning where the case is in its life (pre-filing, answer filed, discovery, motion pending and so on). It lists what has been done since the last check-in. Upcoming deadlines and hearings appear in a table:

```markdown
| Date | What | Action needed by |
|---|---|---|
| [date] | [deadline/hearing] | [date] |
```

After that come the issues needing your input and a section headed "Student's assessment".

Read that last section as the student's work. It is meant to carry strengths, concerns and strategic questions, and the template closes with a note to the student: "AI-ASSISTED DRAFT — student should revise the assessment section especially; that's your thinking, not a summary of notes".

One judgment is reserved for you in the skill's client-facing mode. Claude is told to keep weaknesses in the case out of updates written for the client, along with jargon and legal analysis such as IRAC. The exception is when it is time to have that conversation with the client, and the skill says that deciding so is a call for the professor, not something a status update settles.